**One ledger row per stalled job, with no extra request**

A bike-share operator has agents plan overnight fleet rebalancing. Whenever a job stops for lack of funds, the developer wants to log its cost, and currently makes a separate fetch after each stop.

The Claude Managed Agents session stream already delivers the figure. A budget pause arrives in this order:

1. `session.thread_status_idle`, for each thread as it pauses
2. `session.usage`
3. `session.status_idle` with `stop_reason: budget_reached`

`session.usage` is a snapshot of the session's cumulative usage and tracked list cost, and it always comes immediately before that final idle event. The stream handler can keep the most recent `session.usage` in a variable and write its `list_cost` to the ledger when the `budget_reached` idle arrives. The handler must read the session stream for this, because child threads' own streams do not carry `session.usage`.